**Total beginner question: my agent in Claude Managed Agents needs to see our source code, which lives on GitHub. Should my Ruby app upload it file by file?**

You can mount the whole repository instead. When you create the session with the beta call `client.beta.sessions.create`, add a hash of type `"github_repository"` to the `resources` array.

```ruby
session = client.beta.sessions.create(
  agent: agent.id,
  environment_id: environment.id,
  async_tools: {type: "enabled"},
  resources: [
    {
      type: "github_repository",
      url: "https://github.com/org/repo",
      mount_path: "/workspace/repo",
      authorization_token: "ghp_your_github_token"
    }
  ]
)
```

Here `url` points to the repository on GitHub, `mount_path` says where it is mounted in the session, and `authorization_token` holds your GitHub token. The agent and the environment already exist at this point, and the session refers to them by ID.